**Dreaming sessions and memory stores**

A dreaming session consolidates the fragmented content of a Claude Managed Agents memory store (beta). It does not modify the original store. The consolidated result goes into a separate, new output store. Two steps follow for the developer: switch sessions over to the output store, and then archive or delete the original. This is one way to condense memory before a store reaches its 10,000-memory limit.